**Finding out whether a device supports HD in the Zoom Video SDK**

Two values tell a Zoom Video SDK app what a device can do with video: `hdSupported` reports whether HD is supported, and `maxResolution` reports the maximum resolution. Both are properties of one capabilities object. In the HD Video Resolution guide of the partner-built Zoom plugin, part of Anthropic's knowledge-work-plugins repository, that object comes from awaiting `stream.getVideoCapabilities()`.

```javascript
const capabilities = await stream.getVideoCapabilities();
console.log('HD supported:', capabilities.hdSupported);
console.log('Max resolution:', capabilities.maxResolution);
```